A wrong app type or insufficient permissions can make recording unavailable in the Zoom Windows Meeting SDK. Recording needs a special SDK app type, one case of a broader point in the Zoom plugin's guide (anthropics/knowledge-work-plugins): what features are available depends on the SDK app type, and some require specific permissions. Two tests therefore come before `StartRawRecording()`. The `IMeetingRecordingController` must exist, and its availability check must return `SDKERR_SUCCESS`:

```cpp
IMeetingRecordingController* recordingCtrl = meetingService->GetMeetingRecordingController();
if (recordingCtrl) {
    SDKError canRecord = recordingCtrl->CanStartRawRecording();
    if (canRecord == SDKERR_SUCCESS) {
        recordingCtrl->StartRawRecording();
    }
}
```

That availability check is `CanStartRawRecording()`.